Home inspectors dictate notes, and an app turns them into reports covering roof, plumbing, wiring and foundation. The prompt says only "write up the inspection." On Claude Opus 4.6 at a cheap setting, reports came back with helpful extras. On Claude Opus 4.7 they are sparser.

The cause is how the newer model treats effort, the `output_config.effort` value on the Claude Messages API that governs token spending. Claude Opus 4.7 respects effort levels more strictly than Claude Opus 4.6, especially `low` and `medium`. At lower levels it scopes its work to what was asked and does not volunteer more.

On Claude Opus 4.7, `low` is efficient but best for short, scoped tasks. A multi-section report at `low` should come with an explicit checklist in the prompt, for example: "Cover each item: 1. Roof. 2. Plumbing. 3. Wiring. 4. Foundation. 5. Recommended repairs."